Before approving a pilot, a product manager at a publishing house asks her developer what happens between the moment their server sends a question and the moment an answer returns. The developer's whiteboard just says "magic" at that point. For Claude on Google Cloud's Vertex AI, he can replace the word with four stages that begin once Vertex receives the request. Tokenization breaks the input text into small chunks called tokens. Embedding converts each token into a long list of numbers representing its possible meanings. Contextualization adjusts each embedding based on its neighbors so that the fitting meaning stands out. Generation passes the result through an output layer that produces probabilities for the next word. Claude selects a word, adds it to the sequence, and repeats the process.